A marketing coordinator, Hana, posts in Slack all day and wants her morning update to cover only what she said recently, leaving out colleagues' messages and older conversations. In the partner-built Slack plugin from anthropics/knowledge-work-plugins, the `standup` command narrows the search with two conditions. It tells Claude to call `slack_search_public` with the filter `from:<@USER_ID>` and with `after:` set to yesterday's date.

The first condition keeps only messages sent by Hana; her user ID comes from an earlier call to `slack_read_user_profile` made with no `user_id`. The second sets the time window, and the command explains its purpose this way: "This captures messages from the last working day." The messages found are then sorted into standup themes.